**Beginner question: can I iterate over a `StreamResponse` directly in the Anthropic Java SDK? An older project I inherited doesn't seem to allow it.**

You can on version 3.3.0 or later. That release of the Anthropic Java SDK, dated 2026-10-23, made `StreamResponse` iterable, so you can loop over the response object itself.

The project you inherited may depend on an earlier release, so check its version. Be careful with the date, because versions 3.2.0 and 3.3.0 were both released on 2026-10-23, and only 3.3.0 contains this change. Going by the version number avoids the confusion: 3.2.0 and anything older predate the iterable `StreamResponse`.